Four fields make up the Account tab in Claude for Government: Email, Organization, Role, and Seat tier. Email is the address you sign in with. Organization is the one you belong to within your agency's tenant. Role describes what you are allowed to manage. Seat tier covers how much Claude usage you get and which Claude models you may use. All four are read-only.